**v2 beats baseline by a little in my hillclimb report, yet the cell has no tint. Rendering bug?**

More likely the difference is within noise, which the renderer deliberately leaves neutral. Heat-tinting is gated on the `.significant` flag inside the variant's `paired` field in the `hillclimb/v2` `state.json`:

```ts
paired?: { [split]: { [metric_id]: PairedDelta } }
```

A `PairedDelta` summarizes the per-case differences between the variant and the baseline for one metric. It holds `mean`, `ci_lo`, `ci_hi`, `n` and `significant`, and `significant` is true when the confidence interval excludes zero. The numbers are kept there for audit, so open v2's `paired` entry for that split and metric and check whether the range from `ci_lo` to `ci_hi` spans zero.